**`precomputeCompactionEnabled`: type, scope and default**

`precomputeCompactionEnabled` is a Boolean Claude Code setting that you can put in any settings file: user, project, local or managed. It governs precompute compaction, in which Claude Code writes a conversation summary in the background before the context fills up. The key is unset by default, so the feature is on for Pro, Max, Ultra, and Team plans in the sessions where it's available. From v2.1.219 until v2.1.283, the default was `false`.

```json
{
  "precomputeCompactionEnabled": false
}
```